A freight forwarder is adding Claude to three systems that need shell access: a TypeScript dashboard, a Java routing service and a C# warehouse client. The lead developer wonders whether one snippet can be pasted into all three.

All three need the Claude API bash tool, but the declaration depends on the language. TypeScript uses a plain object, as do Python, Ruby and cURL:

```json
{"type": "bash_20250124", "name": "bash"}
```

Java uses a builder from the package `com.anthropic.models.messages`:

```java
.addTool(ToolBash20250124.builder().build())
```

C# uses a class from the namespace `Anthropic.Models.Messages`:

```csharp
Tools = [new ToolBash20250124()]
```

None of the forms includes an `input_schema`, because the bash tool's schema is built into the model and cannot be modified. In each system the forwarder's own code runs the commands: Claude returns a `tool_use` block, and the application executes it in an isolated environment and replies with a `tool_result`.